**Planning a Compliance API export that covers chats, projects and group membership. Is that a separate permission for each kind of data?**

One scope covers all of those. The read endpoints for chats, messages, files, artifacts, projects, sessions, organization users, user preferences and group members accept `read:compliance_user_data`. They also accept `read:org_audit`, a read-only audit scope that covers every Compliance API read endpoint. A valid key that has neither scope receives a 403 with type `permission_error`:

```text
Missing required scopes. Got: ['read:compliance_activities'] Needed one of: ['read:compliance_user_data', 'read:org_audit']
```

`Got:` lists the scopes on your key, and `Needed one of:` lists the scopes that the endpoint accepts. Select the scope when you create the Compliance Access Key, since it cannot be added afterward.